**Retention and `delete()` in `RedisSessionStore`**

`RedisSessionStore`, the reference Redis adapter for the `SessionStore` transcript protocol in the Claude Agent SDK for Python, never expires keys on its own. To expire transcripts, configure Redis key expiration or run a scheduled sweep over the prefix you gave the store. The adapter does implement `delete()`, which cascades to a session's subpath lists (subagent transcripts) and its index entries. That method is called only when you invoke `delete_session_via_store()` from the SDK.